Repository caching in Claude Managed Agents (beta) applies to GitHub repositories that you mount into a session sandbox as a `github_repository` resource. Once a repository has been cached, later sessions that mount that same repository start faster. An agent that reviews code in `https://github.com/org/repo` across many sessions benefits from this.